**In the Anthropic Terraform provider, `state` on `anthropic_compliance_settings` is a nested object with enabled and disabled branches, not a plain boolean. Correct?**

Correct. The `state` attribute, which tells whether the Compliance API is enabled for the organization, has two nested attributes, `enabled` and `disabled`. Their full paths are `state.enabled` and `state.disabled`. Both are read-only, and both are of type Attributes, so neither is documented as a true/false value. The nested schemas documented for `state.enabled` and `state.disabled` list no fields, which means the reference page shows nothing further to read inside either one. This describes the public beta of the provider, which may see breaking changes.